**`async_tools` and `permission_policy` in Claude Managed Agents**

`async_tools` and `permission_policy` are two Claude Managed Agents fields that appeared in version 2.19.0 (2026-12-09) of the Anthropic Python SDK. They attach to different objects. `async_tools` was added to sessions and to deployments, as part of the release that introduced async tools. `permission_policy` was added to custom tools, under the heading of Managed Agents custom tool policies.